An on-call engineer for a supply-forecasting product finds three failed jobs, with statuses `400`, `403`, and `503`. Each job updates a Claude Platform user profile, under the `platform-efs-attestation-2026-11-05` beta, to mark an end customer as eligible for zero data retention (ZDR). The statuses call for different responses:

* **`400`:** Possible causes include an `elst_` eligibility list ID that isn't a published version or has been retired, and an organization with no access to the list.
* **`403`:** Either the credential lacks the role that it needs, or the organization can't mark end customers. In the second case, confirm that the Platform Zero Data Retention terms were accepted and that the credential belongs to the organization serving the end customers.
* **`503`:** Anthropic couldn't check access, so send the request again.